**`boto3.client(service_name="bedrock")` for listing Claude models**

`boto3.client(service_name="bedrock")` creates the Boto3 (Python) client used to list Claude models on Amazon Bedrock. Calling `list_foundation_models(byProvider="anthropic")` on it yields a response with a `modelSummaries` list. Each entry has a `modelId`, and that value is a base model ID without an inference profile prefix such as `global`.

```python
import boto3

bedrock = boto3.client(service_name="bedrock")
response = bedrock.list_foundation_models(byProvider="anthropic")

for summary in response["modelSummaries"]:
    print(summary["modelId"])
```